A materials planner finds the same part typed with stray spaces in one export, in lowercase in another and with extra zeros in front in a third. She wants the records matched without losing how each system spelled it.

Step 4 of the data-consolidate skill, in the Claude for Manufacturing plugin (anthropics/claude-plugins-official), handles this with a normalization ladder: a set of cleanup rules applied to a key in a fixed order.

1. trim
2. case
3. punctuation
4. leading zeros
5. revision suffix

The comparison uses the normalized form, while the original value is stored verbatim, so her spellings survive. Each normalization that fires is logged and can be reported, which lets her see which rule produced a match. The ladder, the six keys and the source of truth for each are written in the skill's `reference/join-keys.md`.